A freight company pulls shipper name, weight and destination out of thousands of bills of lading each night, then loads the results into a tracking system. The engineer has refined the prompt for months. His main fear with a new model is helpful improvisation, such as an extra field or an unrequested rewrite that breaks the loader.

Claude Opus 4.8 suits this job because it follows instructions literally: it does not infer requests that were never made, and it does not quietly carry an instruction over from one item to another. The payoff is precision and less thrash. Claude Opus 4.8 generally performs better for API use cases with carefully tuned prompts, for structured extraction, and for pipelines where behavior should be predictable, and the nightly job is all three. His part is to name each wanted field in the prompt explicitly.